`$client->messages->batches->create()` is the method in the Claude API PHP SDK that creates a Message Batch, a group of message requests submitted together. It takes a named argument, `requests:`, whose value is an array with one entry per request. The call returns a batch object, and `$batch->id` identifies that batch in later calls.

```php
$batch = $client->messages->batches->create(requests: [
    ['customID' => 'req-1', 'params' => ['model' => 'claude-opus-5-6', 'maxTokens' => 1024, 'messages' => [...]]],
    ['customID' => 'req-2', 'params' => [...]],
]);
```